**I'm fairly new to all this and mostly want Claude to tell me what's running in my Google cloud and which disks belong to which machine. Does the Google Compute Engine plugin have anything for that?**

It does. Three of the tools in the Google Compute Engine MCP server, a plugin on the Claude marketplace, are for inspecting instances, which are the machines you're describing. `list_instances` lists your instances, `get_instance_basic_info` returns basic information about an instance, and `list_instance_attached_disks` lists the disks attached to an instance. That last one matches your question about which disks belong to which machine.